`md5sum` prints a hexadecimal string, the response header holds something shorter, and a brewery equipment dealer's shell script declares every manual it copies from claude.ai chats damaged.

The two values use different encodings. On a file content response from the Compliance API (Claude Enterprise), `Content-MD5` is the MD5 digest of the served bytes, base64-encoded as RFC 1864 specifies. The script has to encode its own digest the same way before comparing:

```bash
openssl md5 -binary manual.pdf | base64
```

Two other headers on that response are worth handling. `Transfer-Encoding: chunked` is always set, because the file is streamed as chunked binary. `Content-Type` gives the MIME type recorded for the stored content; for a document that claude.ai stored as extracted text, it can still name the original document format, so the real format has to be read from the bytes.